**Can I lock a repo down by attaching an extra read-only Bundle?**

*My idea is to add a Claude Tag Bundle that lists `acme/infra` as read-only so that sessions in our Slack channel stop writing to it.*

That won't restrict anything. A Claude Tag session can write to a repository if any one of its Bundles grants write access, even when another grants only read-only access. For the same reason, removing `acme/infra` from one Bundle with the Claude Tag API (beta, Claude Enterprise organizations only) doesn't end write access that another Bundle grants. Check every Bundle the session has, including Bundles that Claude Tag manages, such as the channel's own Bundle.